Someone at a bicycle courier firm picked 1024x768 for screen captures out of habit. The dispatch program that Claude operates runs on a 2560x1440 widescreen display, so the two shapes don't match.

The computer toolset, in beta in the Python and TypeScript SDKs, lets a driver (the class that operates the desktop) return screenshots at a size other than the display's. That size should have the display's aspect ratio and stay the same for every full screenshot in the session. For this monitor, 1280x720 qualifies:

```python
SCREENSHOT_SIZE = (1280, 720)
DISPLAY_SIZE = (2560, 1440)
```

Both axes then scale by two. A point sent as `[640, 360]`, which is a pixel position in the screenshot, lands on display pixel `(1280, 720)`. The SDK passes points through unchanged, so the driver performs this conversion itself before acting.